Seeing the websites and the approach up front lets a user confirm that a browser task is set up correctly before any work begins. The classic side panel of Claude in Chrome provides this in "Manually approve" mode by turning the prompt into a proposed plan. If the plan is wrong, the user rejects it with "Make changes" and sends a new prompt describing the fixes; if it is right, "Approve plan" starts the work.